**I thought every tool call needed a `tool_result` from me. Claude called web search through the Claude API, so what do I send back for it?**

No `tool_result` is needed for that call. The rule you remember applies to client `tool_use` blocks, where your code does the work. Web search is a server tool: the Claude API executes it internally and records the call as a `server_tool_use` block.

The result arrives in a tool-specific block, `web_search_tool_result` in this case, which comes after the `server_tool_use` block within the same assistant turn. Its `tool_use_id` links it to the call.

One case differs in timing. If Claude calls one of your client tools at the same time, the search runs only after you return the client `tool_result` blocks in your next request.